In the Messages API, web fetch is a tool that Claude uses to retrieve the full content of specified webpages and PDF documents. It is available there on all models across three platforms: the Claude API, Claude Platform on AWS, and Claude Models on Google Cloud (Anthropic managed). A request turns it on with an entry in `tools`, and settings such as `max_uses`, domain lists, `citations` and `max_content_tokens` belong on that entry.

```json
{
  "type": "web_fetch_20250910",
  "name": "web_fetch",
  "max_uses": 5,
  "citations": {"enabled": true}
}
```